**Which Claude API endpoints actually exist on `bedrock-runtime`? Short list, please.**

The Messages API is supported for Claude on Amazon Bedrock's `bedrock-runtime` endpoint. These API endpoints are not supported there:

- Message Batches
- Models
- Admin
- Compliance
- Usage and Cost

In practice, code that creates messages has a counterpart on `bedrock-runtime`, the endpoint that serves the `InvokeModel` and `Converse` APIs. Code that calls any of the five endpoints above has none. If you are moving an application over from the Claude API, search it for calls to Message Batches, Models, Admin, Compliance, and Usage and Cost, because those calls can't be pointed at this endpoint.